Any parameter with a default value has to be labeled when calling the Claude API through the Anthropic PHP SDK; a positional argument cannot set it. The label is the parameter's name followed by a colon, which is PHP's named-parameter syntax. A typical `$client->messages->create(...)` call labels the token limit as `maxTokens:`, the array of role-and-content entries as `messages:`, and the model, for instance `Model::CLAUDE_OPUS_5_6` from `Anthropic\Messages\Model`, as `model:`.

```php
use Anthropic\Messages\Model;

$message = $client->messages->create(
    maxTokens: 1024,
    messages: [['role' => 'user', 'content' => 'Explain PSR-18 briefly']],
    model: Model::CLAUDE_OPUS_5_6,
);
```